**Q: Which endpoints work with session events in the beta Managed Agents API on Amazon Bedrock?**

There are three, and each path includes the session's ID. List Events returns a list of the session's events, Send Events delivers events to the session, and Stream Events streams the session's events.

```
GET  /anthropic/v1/sessions/{session_id}/events          List Events
POST /anthropic/v1/sessions/{session_id}/events          Send Events
GET  /anthropic/v1/sessions/{session_id}/events/stream   Stream Events
```

Listing and sending share one path and differ by HTTP method: `GET` reads and `POST` sends. Streaming is also a `GET`, with `/stream` added to the end of the path.